**Q: Our company runs Claude Code through Vertex. A coworker told me the self-paced version of `/loop` is off limits for us. True?**

Your coworker's information predates a change. Claude Code 2.1.248 (August 27, 2026) made two behaviors of the `/loop` command always available: the self-paced dynamic mode, and the no-prompt autonomous default, which is what applies when you run `/loop` without giving it a prompt. The change explicitly included Bedrock, Vertex, and Foundry.

A Vertex session on 2.1.248 or later is therefore covered, and so are teams on Bedrock or Foundry. If either behavior seems to be missing on your machine, run `claude --version` and check whether the installed version is older than 2.1.248.